A `stop_reason` of `"compaction"` appears on the response when the Claude API returns an on-demand summary. In this beta feature, a request with `"compaction": {"type": "summarize"}` has every one of its messages summarized once. The response content is the `compaction` block by itself, which holds the summary, and neither a reply nor thinking comes with it.